Claude Opus 5.5 is one of two fallbacks for fast mode users whose code is migrating from Claude Opus 5.5 or Claude Opus 5 to a place where Claude Opus 5.6 has no fast mode. The other fallback is standard speed on Claude Opus 5.6, which means removing `speed` from the request. Leaving `speed: "fast"` in a Claude Opus 5.6 request isn't workable in that situation, because it returns an error.